Picture a brand manager at L'Oréal with a one-off question about her products in a particular country. The older way to answer it was to build a custom dashboard for that single ad-hoc question. With L'Oréal's Claude-based conversational analytics, she can ask the question directly in natural language. Claude acts as orchestrator: it determines which specialized agents to engage, such as those for product master data and geography master data, coordinates their work, and synthesizes a clear answer with supporting data visualizations. L'Oréal wanted this because a key challenge was letting employees access and analyze data without technical expertise or dashboard development for each inquiry. The Claude Platform case study on L'Oréal calls the shift a fundamental change in how the workforce can access and analyze information.